HTTP statuses 401, 403 and 404 each mark a different key problem on the Claude Compliance API. A 401 means a Compliance Access Key (`sk-ant-api01-...`) or an Admin API key (`sk-ant-admin01-...`) was sent but did not authenticate. A 403 means the key is valid but carries none of the scopes that the endpoint accepts. A 404, in the case called Request not authenticated, means the request had no key or a key of another type. That 404 behavior applies to every endpoint except organization settings and Security posture.